# Troubleshooting: extra text around a summary from the Claude Messages API

These entries apply to Python code modeled on the Claude Cookbook guide "Summarization with Claude" (August 2024), whose request looks like this, with `max_tokens` defaulting to 8192:

```python
response = client.messages.create(
    model="claude-sonnet-5-5",
    max_tokens=max_tokens,
    system="You are a legal analyst known for highly accurate and detailed summaries of legal documents.",
    messages=[{"role": "user", "content": prompt}],
    stop_sequences=["</summary>"],
)
```

**The reply opens with chatty text before the summary.** The guide has two defenses against such a preamble. The first is the sentence "Do not preamble." in the prompt, which constrains the output to the answer alone and is especially important when the prompt carries little other instruction. The second is to ask for tags ("Wrap your entire summary in `<summary></summary>` tags.") and discard whatever comes before them:

```python
summary = get_text(response).split("<summary>", 1)[-1].strip()
```

In that line, `get_text` is the notebook's helper for the reply text. The split removes everything up to and including the opening `<summary>` tag, and `strip()` removes surrounding whitespace.

**The closing `</summary>` tag is missing from the reply.** This is expected. A stop sequence is a string at which generation ends, and `stop_sequences=["</summary>"]` both halts Claude once the summary is complete and trims the closing tag. The cleanup code therefore only needs to handle the opening tag.

**Text continues after the summary.** Check that the request passes `stop_sequences=["</summary>"]` and that the prompt asks for the `<summary></summary>` wrapper. The two parts work as a pair, because the prompt is what leads Claude to write the string that the stop sequence is waiting for.